rust-analyzer-lsp, the Rust language server plugin for Claude Code in Anthropic's anthropics/claude-plugins-official repository, lists several ways of installing rust-analyzer in its README. The one marked as recommended goes through rustup, which adds rust-analyzer as a component with a single command:

```bash
rustup component add rust-analyzer
```

Homebrew, Linux package managers and a manual download are listed after it as alternatives.